**Q: First eval ever. Someone asked what testing our Claude app will cost, and I have no idea where the number should come from.**

It comes from a measurement, in three steps. First, run a pilot of at least one real case through the app, after the eval's owner has explicitly approved that first paid call. Second, read the `usage` recorded for that run. Third, multiply up to the size of the full input set. Two shortcuts are tempting, and you should avoid both. Guessing token counts is routinely off by 3-10×, which is too wide for a figure someone will plan around. Surveying historical logs doesn't replace the pilot either: the multiplication should start from the pilot's measured `usage`.